Approval of the design comes through a document called the brief, which has three parts: a table of the Claude Managed Agents primitives in use, a section on later versions (v1/v2), and a table of evals. The founder signs off on it via AskUserQuestion. Before that, the founder hears a warm welcome, 2–3 examples and an open question, and explains the idea without being steered, while limits on the agent come up only when the context raises them. All this is the first step of Anthropic's launch-your-agent skill for Claude Code.